`type` is the discriminator at the top level of an Inference hooks request body. Inference hooks, available only to Claude Enterprise organizations, send each event to an AI security server, the HTTPS service that returns allow or deny verdicts. The value `"prompt"` marks a governed inference request, `"tool_call"` marks a model response that contains tool calls, and `"file"` marks a file that a file check covers. For forward compatibility, the server should handle any other value gracefully.